**Q: What comes back from a Zoom server-to-server token request?**

A JSON object. Server-to-Server OAuth is Zoom's method for server-side automation with no user interaction, and the Zoom plugin's authentication reference, in Anthropic's knowledge-work-plugins repository, shows this example response to its access token request:

```json
{
  "access_token": "eyJ...",
  "token_type": "bearer",
  "expires_in": 3600
}
```

The example has three fields. `access_token` holds the token itself, shortened in the example to `eyJ...`. The `token_type` field has the string value `"bearer"`, written in lowercase, and `expires_in` has the numeric value `3600`.